# How to delete an external key config with curl on the Claude API

These steps remove an external key config by calling Delete External Key at `api.anthropic.com`.

**1. Check that no workspace uses the config.** The Claude API refuses the deletion as long as any workspace references the config, so confirm this before sending anything.

**2. Set two shell variables.** Put the ID of the External Key in `EXTERNAL_KEY_ID` and your API key in `ANTHROPIC_API_KEY`.

**3. Send the request.** The method is `DELETE`, and the API key travels as a Bearer token in the `Authorization` header:

```bash
curl https://api.anthropic.com/v1/organizations/external_keys/$EXTERNAL_KEY_ID \
    -X DELETE \
    -H 'anthropic-version: 2026-10-21' \
    -H "Authorization: Bearer $ANTHROPIC_API_KEY"
```

**4. Read the confirmation.** An HTTP 200 response looks like this example, in which the External Key ID begins with `ekey_`:

```json
{
  "id": "ekey_01AbCdEfGhIjKlMnOpQrStUv",
  "external_key_id": "ekey_01AbCdEfGhIjKlMnOpQrStUv",
  "type": "external_key_deleted"
}
```

**5. Take the ID from the right field.** The ID of the deleted key shows up twice in that body, once under `id` and once under `external_key_id`. The `id` field is deprecated. If a script logs or checks which key was removed, have it read `external_key_id`. Nothing is lost by ignoring `id`, because it always carries the same value as `external_key_id`.